**Our team is reading the enterprise-devops example from plugin-dev. It looks like security isn't one big check but is spread over several hooks. Have we understood that properly?**

You have. The `enterprise-devops` example, the advanced Claude Code plugin in the plugin-structure skill of Anthropic's plugin-dev plugin, describes its security automation as multiple security hooks acting at different points. It lists three: secret scanning before writes, permission validation on session start, and configuration auditing on completion. In its `hooks/hooks.json`, `scan-secrets.sh` runs under `PreToolUse` with the matcher `"Write|Edit"`, `validate-permissions.sh` runs under `SessionStart`, and the `Stop` event includes `check-config.sh`. The example also names "Layered security hooks and validation" among its scaling considerations.